A better-funded company has launched a lookalike of Chloe's translation tool, and her team asks what they still have that the newcomer lacks. Anthropic's Founder's Playbook for AI-native startups points to accumulated user data and describes its compounding value as a loop. Users generate behavioral signals, such as which outputs they accept and which they reject, and those signals inform the product roadmap. Each improvement makes the product more useful, which drives more usage, which creates more feedback, which drives more improvement. The playbook argues that this data is time-locked, context-specific and impossible for a copycat to recreate. A rival, it says, cannot buy the behavioral fingerprint of thousands of users who have been refining their workflows inside a product.